API account holders looking in the Claude Console for the tool where they can try a model before writing code should look for the name Playground. Anthropic previously called that tool Workbench. The rename was published on the claude.com changelog, in an entry for API accounts whose headline states it directly: "Workbench is now Playground."